**Q: I only converted an OFL font to a different format and didn't touch the design. That's not a modification under the SIL Open Font License, is it?**

It is. Version 1.1 of the SIL Open Font License, reproduced in the anthropics/skills repository's THIRD_PARTY_NOTICES.md, counts changing formats as one way to create a "Modified Version." The term covers any derivative made by adding to, deleting or substituting, in part or in whole, any components of the Original Version (the components as the Copyright Holder(s) distributed them). It also covers derivatives made by changing formats or by porting the Font Software, the files released under the license, to a new environment. A format conversion alone therefore fits the definition.